A rejected call to an OAuth-only Admin API endpoint, such as service accounts or federation rules, can have a simple cause even when a valid `org:admin` token sits in `ANTHROPIC_AUTH_TOKEN`. The shell may also define an API key. Given both variables, the Anthropic SDK and the `ant` CLI choose the key, which those endpoints refuse. The variable to leave unset whenever a bearer token is intended is `ANTHROPIC_API_KEY`.